**My new session in the Claude Desktop Code tab has the prompt box in the middle of the window. How do I choose my project and where it runs?**

Use the two menus under that centered prompt box. The first control is the folder menu. It lists recent folders and an **Open a folder** option, plus a **Repositories** submenu for cloud sessions and an **Environments** submenu holding your saved environments.

The second control is the **Runs on** menu, which sets where Claude runs. Select **Local** or **Cloud** there. If you want an SSH connection or a WSL distribution, open that menu's **Other machines** submenu.